Save plugin is the option you select to keep a financial services plugin that Claude has customized for your firm. After you ask Claude to customize one of Anthropic's financial services plugins, Claude makes the changes and shows the result as a file card. Selecting Save plugin adds that customized plugin to your account.